**Q: How does the TRES matching skill find out whether an accounting system is connected?**

In its first step, the `tres-invoice-bill-matching` skill of the TRES Finance plugin for Claude Code runs this GraphQL query:

```graphql
query { integration(first: 50) { results { id integratedApp isErp connectionStatus companyName } } }
```

It keeps only the results where `isErp == true` and `connectionStatus == "ACTIVE"`, so an integration counts when it is an ERP (an accounting system such as Xero, QuickBooks Online or NetSuite) and its connection is active. Rows with an empty `integratedApp` are ignored, because according to the skill the API occasionally returns a null row.